`input_schema` spells out the arguments of a custom tool, a tool your code runs, in Claude Managed Agents (beta). It belongs in the tool's entry in the agent's `tools`, next to `"type": "custom"`, `name` and `description`. The value below, written for an order lookup, defines an object with one string property, `order_id`, and marks that property as required:

```json
{
  "type": "object",
  "properties": {
    "order_id": { "type": "string", "description": "The order ID" }
  },
  "required": ["order_id"]
}
```